**I just inherited admin duties for our Google Cloud project. When I remove someone who used Claude agents, is there follow-up work, or does it all go away with the account?**

There is follow-up work. With Claude Managed Agents on Claude Models on Google Cloud (Anthropic managed), revoking an identity's Google Cloud access doesn't stop what that identity created: running sessions keep running, and scheduled deployments (beta) keep firing. So each time you remove a user, review every session and deployment the person created. Do the same review whenever you rotate a service account.

For the ones that should end, stop a deployment by pausing, updating or archiving it. Stop a session by sending `user.interrupt` (no `user.message` afterward), waiting until its status is `idle`, and archiving or deleting it if it's no longer needed.